A parent organization admin can create or delete a cross-organization key when it carries group scopes only, and so can a parent organization owner. Once Compliance API scopes are involved, the owner role is required. These rules apply to keys under Centralized Management, available when the enrolled parent includes a Claude Enterprise organization. Both creation and deletion take place under **Identity and access** on admin.claude.com, at https://admin.claude.com/api-keys.